Prompt cache hits in a Claude API conversation with thinking let earlier turns, reasoning included, be billed at the cache read rate. Two actions can lose them. One is changing the thinking settings, which have to stay the same for the cache to keep matching. The other is thinking block clearing, which removes thinking blocks from earlier turns and causes the cache to miss from the first cleared block.